**A budget pause defers the turn on a run's notice**

The session budget in Claude Managed Agents (beta) can pause a session, and that pause also delays the agent's response to a finished dynamic workflow run. Normally the agent takes a turn on the ending notice that the server sends once a run is over. When the run ends while the session is paused at its budget, that turn is withheld until the client raises the budget or removes it.